**Worked example: matching a project plan to WeWeb plugin tools**

Suppose someone who uses WeWeb's no-code editor wants Claude to help build a small book catalogue. The WeWeb plugin in the Claude marketplace lists named tools, meaning actions available to Claude, and the plan can be matched against those names. The plugin's listing gives no required order, so the sequence below is only this example's.

1. **The page.** The catalogue needs somewhere to appear. `createPage` is the listed tool for a new page, and `addSection` and `addElements` are the ones for sections and elements.
2. **The table.** A column for the author's name corresponds to `addWeWebTableColumn`, and a row for one book corresponds to `addRowToWeWebTable`. A constraint on the table would point to `addWeWebTableConstraint`.
3. **Views and integrations.** For a view of a table, the matching name is `createTableView`. The plugin also lists `createTableIntegration` and `createTableViewIntegration`, should the plan call for either kind of integration.
4. **Workflows.** Outside its backend workflow tools, the plugin has four tools for creating workflows. A page workflow matches `createPageWorkflow`, an element workflow matches `createElementWorkflow`, and app and function workflows match `createAppWorkflow` and `createFunctionWorkflow`.
5. **Environment variables.** If the project needs one, `createEnvVariable` is the tool listed for creating it.

Pages and elements turn up twice in this plan: once in the building tools `createPage` and `addElements`, and again in the workflow tools `createPageWorkflow` and `createElementWorkflow`.